The `reg-gap-analysis` skill in the AI Governance plugin of Anthropic's claude-for-legal repository instructs Claude not to rely on hardcoded reference tables for specific regimes. For each regulation in scope it calls for research into the currently operative text: which obligations attach to the company's role (provider/builder, deployer, importer, distributor), which tier the system occupies under the regime's own classification, which dates are live and which are phase-in, and whether delegated acts, implementing acts or regulator guidance affect interpretation. Primary sources are cited with pinpoint references, and ambiguity is flagged for attorney judgment.